An administrator who needs to manage workspaces, attribute activity to end customers, look up rate limits from code, or cap spending has a matching feature for each job on Claude Models on Google Cloud (Anthropic managed). Workspace management happens in the Claude Console or through the Admin API. End-customer attribution is the job of user profiles. Reading limits programmatically is what the Rate Limits API offers on this platform. Capping spend for an organization or for a single workspace is done with spend limits, found in the Claude Console.